**Legacy ZDR and Claude API calls from self-hosted Managed Agents**

Legacy zero data retention (Legacy ZDR), if your organization has that arrangement, covers the model calls that a self-hosted Claude Managed Agents server makes to the Claude API. It covers them in the same way as other calls to the Messages API. This applies when the Claude API is the inference provider, meaning the service that answers the server's model calls. In that setup, the data retention agreement and settings that your organization has with Anthropic apply.